`results.jsonl`, the per-case score file in the `/claude-api build-eval` workflow for evaluating Claude apps, must contain only attempts that produced a scorable output. The runner resumes after a crash by skipping every `(case, rep)` key already written, where `rep` is the repetition number. A failed attempt written at that key would therefore be skipped forever and never re-run. The row would also count a plumbing problem, such as a grader crash, as a model failure. Those attempts belong in the `errors.jsonl` sidecar.